**Porting notes for C#, Go, Java and PHP clients of Claude Sonnet 5.6**

The Messages API rules for `claude-sonnet-5-6` don't depend on the language, but some fields are spelled differently across SDKs. Search your code for these names.

| API field | Other spellings |
| --- | --- |
| `thinking` | `Thinking` in C# and Go |
| `messages` | `Messages` in C# and Go |
| `max_tokens` | `maxTokens` in Java and PHP, `MaxTokens` in C# and Go |

**Where the thinking field is set.** The only type that Claude Sonnet 5.6 accepts is `"adaptive"`, under which the model determines when and how much to think. Replace any setting that turns thinking off or assigns a budget.

**Where the thinking field is missing.** These calls are valid, yet they need attention if they come from Claude Sonnet 4.6, Sonnet 4.5, Sonnet 4 or Haiku 4.5. Those models ran such a call without thinking. Claude Sonnet 5.6 runs it with thinking and raises no error, so a search for the field name won't find these calls and error logs won't either.

**Where the output limit is set.** For every call that used to run without thinking, raise the limit, because thinking draws on output tokens. Start those calls at `low` effort, and update the response code so that it handles thinking blocks.

**Where the message list is built.** Look at the final element. If it is a prefill, meaning an assistant turn that your code wrote in advance, remove it. Claude Sonnet 5.6 can reject such a request with a 400 error.